**Adding an untrusted folder in Claude Code**

A folder that the user has not yet trusted brings up the trust prompt when it is added in a local terminal session of Claude Code, starting with release 2.1.326. Under `claude --bg` the outcome differs, because that command refuses the untrusted folder. The change covers both ways of adding a folder, the `/add-dir` slash command and the `--add-dir` flag.